To study developer productivity or feed a custom dashboard, an organization can pull daily aggregated usage metrics about the people who use Claude Code. The Claude API serves those metrics at `GET /v1/organizations/usage_report/claude_code`. In the beta reference, this operation goes by the name Get Claude Code Usage Report.